Adding an organization-wide mapping to the Claude Tag gateway sample in anthropics/claude-tag-wif-gateway-sample does not change what an individually pinned agent can reach: that agent retains its own services, because an exact match on its subject outranks the organization entry. The organization entry in turn outranks any mapping based on the Slack channel claim. Written as config keys, the precedence order is `principals`, then `organization_principals`, then `channel_principals`.